# Setup review: one person's habits with a custom connector in Claude

A Claude Pro user added a remote Model Context Protocol (MCP) server by URL as a custom connector and described how they use it. Each statement is reviewed below against the precautions for connectors added by URL.

**"I found the URL in a forum post and don't know who operates it."**
Change this. Connect only to servers that come from trusted organizations.

**"I clicked through the sign-in screen quickly."**
The permission scopes are requested during authentication, and they deserve a careful review at that moment.

**"Claude handles prompt injection, so I don't think about it."**
This is partly right. Claude does have built-in protections, but prompt injection remains a risk to be aware of when connecting to a remote server.

**"I pressed Always allow to stop the prompts."**
**Always allow** is meant for trusted servers only. Tool approval requests should be reviewed carefully.

**"I use two of its tools and ignore the rest."**
Block the unneeded ones. Select the connector at https://claude.ai/customize/connectors/yours and set each such tool's permission to **Blocked**.

**"It stays on in every chat, even when I don't need it."**
Turn it off with its toggle in the chat **+** menu when it isn't in use. Outside a project, it then stays off in new chats until it is turned back on.

**"I never check what happened afterward."**
Two things call for monitoring: Claude's actions, for unintended effects, and the tools themselves, for unexpected changes in behavior.